The `k12-lesson-differentiation` skill in anthropics/k12-teacher-skills uses one Design canvas per lesson, divided into canvas pages that hold artboards, each artboard being one printed sheet. Translations or an extra printable go on their own page of that same canvas as another series of artboards. A graphic the teacher projects is handled differently: Claude puts it on its own Design canvas page named "Teacher figures".